# Worked example: checking a hand-written HTTP client against `ant`

A developer has written a small HTTP client that lists agents on the Claude API, where agents are a beta resource. Before going further she wants a known request to compare with hers. The `ant` CLI can supply one, because its `--debug` flag prints the request and response to stderr with the API key redacted. She saves that stream to a file:

```bash
ant --debug beta:agents list 2> cli-trace.txt
```

She then sets the example trace beside her own client's settings.

| Part of the request | What the `ant` trace shows |
| --- | --- |
| Request line | `GET /v1/agents HTTP/1.1` |
| `Host` | `api.anthropic.com` |
| `Anthropic-Beta` | `managed-agents-2026-04-01` |
| `Anthropic-Version` | `2026-10-21` |
| `Authorization` | `Bearer <REDACTED>` |

Method, path and host match her code. The credential matches in form too: the CLI passes it as a bearer value in `Authorization`, and the trace hides only the key.

The difference is in the two `Anthropic-` rows. She had modeled her client on the CLI command, which mentions neither header, so she left both out. The trace shows that `ant` sent them anyway. For the beta header the reason is the `beta:` prefix: commands in that namespace attach the appropriate `anthropic-beta` header for their resource without being asked, and for listing agents the value is `managed-agents-2026-04-01`.

To mirror the CLI's request, she adds `Anthropic-Beta: managed-agents-2026-04-01` and `Anthropic-Version: 2026-10-21` to her client.